`tool.list` is a plugin hook in Claude Code that can add tools or remove them. Version 2.1.323 changed the reach of those edits: according to the changelog, the tools that a `tool.list` hook adds or removes now apply to the model and to every agent.